# Troubleshooting Claude Tag: "I hit API rate limits"

**Symptom.** While working in a Slack thread, Claude Tag (Claude in Slack channels and DMs) posts:

> I hit API rate limits. I'll retry automatically in about 2 minutes — no need to do anything. Mention me to retry sooner.

After the automatic retries are spent, the wording changes to "I hit API rate limits and stopped after retrying. Wait a moment, then mention me to continue."

**Cause.** The Claude API rate-limited your organization's traffic in the middle of the turn. A rate limit concerns how fast requests arrive at a given moment. It doesn't measure how much the organization has used in total. One task sends many API requests in short bursts, which is why the message can show up on an organization's very first request.

**What it isn't.** The message doesn't point to a misconfiguration, and it has nothing to do with the channel spend limit. If the text you received mentions a spend limit, you have a different problem.

**Fix.** Your work is intact. Let the automatic retry run, or pause briefly and mention Claude in the same thread. Either way, Claude picks up where it stopped.

**Related messages.** This message is handled like "I hit repeated API server errors" and like the one that begins "Claude is over capacity right now". In all three cases Claude retries on its own, and a mention in the thread gets an earlier retry.

**When to escalate.** If the message recurs constantly across channels, the organization's sustained traffic is above its rate limits. An admin, meaning whoever manages the organization's Claude account at claude.ai, can stagger heavy use or contact their account team about limits.